Before opening weekend, an engineer on a ski resort's guest-concierge app proposes removing the client-side throttle. His reasoning is that the resort's parent company has reserved Claude API throughput under contract, so those calls should live in a separate lane with no ordinary ceiling.

That reasoning would lead to declined requests. Priority Tier, the legacy service tier that prioritizes an organization's requests over all others, does not bypass regular rate limits. A request assigned Priority Tier pulls from two pools at once: the committed Priority Tier capacity and the regular rate limits. If servicing it would exceed the rate limits, the request is declined.

The two shortages end differently. Running out of Priority Tier capacity sends a request to standard tier, while exceeding the rate limits gets it declined. The throttle should stay, sized against the regular rate limits. Priority Tier applies only to existing commitments, through the contract end date.